The invoice-chase skill in Anthropic's Small Business plugin scores each customer from QuickBooks payment history covering the last 12 months. The score is a label for the customer's payment record, and it sets the tone of the overdue-invoice reminder email. Scoring requires a minimum of 3 invoices. A customer with fewer than 3 invoices on record is given the default score `occasionally-late`, which leads to a Neutral, factual reminder.